Prioritizing work and stopping cleanly both depend on the model knowing how much room it has left. When claude-fable-5-2 is told a token total for a whole agentic run, it watches that number count down as it thinks, calls tools, reads their results and writes output, and it paces itself to finish gracefully. The number is guidance that the model regulates itself against. Claude Platform calls this beta feature task budgets, and a request turns it on with the `task-budgets-2026-03-13` beta header.